**Where a rule event keeps the ID you need**

The field to read on a Claude Tag rule event in the Activity Feed depends on the object and the action. For a domain entry, whatever happened to it, the entry's `id` is in `rule_id`. For a Bundle credential whose rule was created or updated, the credential's `id` is in `injected_credential_id`. For a credential deleted through the beta Claude Tag API, which is for Claude Enterprise organizations only, `ccr_agent_proxy_rule_deleted` puts it in `cascade_trigger_credential_id`.